`/security-review` is the Claude Code command that runs a security analysis before code is committed. It is entered in a Claude Code session opened in the project. That session can be started in the "Code" tab of Claude Desktop, or from a terminal in the project directory:

```
claude
```

Inside the session, the developer runs:

```
/security-review
```

Claude then analyzes the codebase, identifies potential security concerns, and provides a detailed explanation of each issue that it finds for the developer to review.